A drone-mapping company creates all its signing keys in Google Cloud's key management service, and its developer wants agent tokens signed with one of them instead of with a PEM file. Self-hosted Claude Managed Agents supports this for agent identity, the feature that issues signed tokens for agents.

Two settings are involved. `agent_identity.kms_key.provider` (env `CMA_AGENT_IDENTITY__KMS_KEY__PROVIDER`) names the service that holds the key, either `aws_kms` or `gcp_kms`. `agent_identity.kms_key.key` (env `CMA_AGENT_IDENTITY__KMS_KEY__KEY`) is required with it, and its form depends on the provider. With `gcp_kms`, it is the resource name of one key version, so the developer must include the version. With `aws_kms`, it is the key's ARN.

Because the server takes exactly one signing key location, `key_file` and `key_secret` stay unset. `agent_identity.issuer` is still needed.